A quality assurance engineer has patched a local copy of the Anthropic SDK for Ruby and wants to check that nothing broke. She wonders whether something has to be running before the test suite will work.

Something does. In anthropics/anthropic-sdk-ruby, most tests require a mock server, a stand-in for the real API, set up against the OpenAPI spec. CONTRIBUTING.md links to steady, at github.com/dgellow/steady, for setting up this server. The repository provides a script that starts it:

```sh
$ ./scripts/mock
```

The tests themselves are run through rake:

```bash
$ bundle exec rake test
```

The requirement applies to most tests, so she should have the mock server set up before running the suite.